Three requirements sit at the top of the spec for a home-renovation estimator. Claude should reason through tricky measurements before answering, point to the passage of the supplier's price sheet behind each figure, and return results in a fixed shape that the quoting screen can parse. The developer, committed to Amazon Bedrock's `bedrock-runtime` endpoint (the `InvokeModel` and `Converse` APIs), wonders whether these need home-made prompt tricks and regex cleanup.

Each requirement matches a Claude feature that `bedrock-runtime` supports. Thinking addresses the reasoning step, citations address the pointers back to the price sheet, and structured outputs address the fixed response shape. For details on any one of them, the developer can open that feature's page and read its Availability section, where this endpoint is called Amazon Bedrock (`bedrock-runtime`).